**Q: My study partner says the law-student customize menu breaks the profile into eight categories and that one of them is about connected apps. Does that sound right?**

Your partner has it right. `/law-student:customize`, from the law-student plugin in Anthropic's claude-for-legal repository, shows a "customizable map" of the study profile with eight groups: student profile, current classes, learning style, outline preferences, bar prep, seed materials, study workflow and integrations. Integrations is the one about connected apps. It covers the status of document storage, the status of a flashcard app if you have one, and fallbacks. Each group appears with a one-line summary of its current value, and you then pick the one to adjust.